Dynamic workflows in Claude Managed Agents (beta) have Claude write a program that orchestrates agents without Claude's direct involvement. Context and results move programmatically from one agent to another. Because the program handles that passing, the main session thread is free for other things: it can communicate with the user, and it can check in on one or several running workflows to report on their progress.